**Questions and answers: when the merge queue is not the culprit**

These answers come from the fictional example merge-queue triage reference in Anthropic's On-Call Kit, in the GitHub repository anthropics/oncall-kit.

**Which symptoms does the reference cover?**
It lists four. Pull requests (PRs) may be stuck while queue depth grows. The queue may move slowly, with elevated wait time and near-normal throughput. It may be empty while merges still fail to land on the target branch. Finally, one PR may cycle through eviction and re-queueing.

**Everything is waiting longer. Should the queue be tuned?**
Not if runner queue age is elevated too. When wait time is up across the board and the runner queue is also aging, the usual cause is capacity. The reference routes the problem to runner-infra, says to load `runner-infra.md`, and says not to tune the queue. Its example provenance is two sightings, INC-109 and INC-121.

**The queue drained, so why has the target branch not advanced?**
Check whether the post-merge pipeline is failing. If it is, the queue did its job and the stall lies downstream of it. The target branch's pipeline is then investigated as an incident of its own. This pattern is recorded as seen once, in INC-130.

**Can a single PR imitate a full stall?**
It can. Growing depth with throughput near zero, combined with a head PR (the one in first position) that repeatedly fails the same required check, usually means a stuck head. Claude's role under the reference is to propose evicting that PR, and a human takes the action. Depth should afterwards drain at the usual rate.